**Q: Which Claude models does Kepler use, and for what?**

As Anthropic reported on April 30, 2026, Kepler decomposed the workflows of its financial research platform into a multi-stage pipeline and matched different Claude models to different stages. Opus 4.7 took the complex reasoning, such as decomposing intent, resolving ambiguity and producing structured execution plans. Sonnet 4.6 took the higher-throughput stages where tasks are more constrained. The Kepler team lists matching models to stages among its best practices, saying that running everything on one model leaves either quality or cost on the table.